A moving company turns customers' room descriptions into quote estimates with Claude. Its developer has finished `/claude-api build-eval` and holds a baseline score, the result of running the app over the full reviewed input set. She saved only the runner script last time she did something similar, and later could not reproduce anything.

The workflow's recommended commit has four parts: the runner that calls the app, the input examples, the grader that scores each output, and the `.claude/hillclimb/<flow>/` directory without `traces/`, where the transcripts live. The commit message names the flow and the baseline score. With her flow and number, it could read:

```bash
git commit -m "Add quote-estimate eval (baseline 0.81)"
```

The patterns `**/traces/`, `report.html`, `state.json` and `trajectory/` go into `.gitignore` so that derived and bulk output stays out of the commit.